A senior analyst, Dmitri, is mentoring a new hire and wants a short list of the mistakes that slip into otherwise careful analyses, so the trainee knows what to look for when reviewing work.

The `/validate-data` skill in the data plugin of Anthropic's knowledge-work-plugins repository contains such a catalog of common data analysis pitfalls. It includes join explosion (joins multiplying rows), survivorship bias (seeing only entities that still exist), incomplete period comparison (partial versus full periods), denominator shifting (a rate's denominator changing between periods), average of averages (averaging pre-computed averages), timezone mismatches (data recorded in different timezones) and selection bias in segmentation (segments defined by the outcome). Each entry describes the problem and how to prevent it.

In the skill's workflow, the third step reviews an analysis systematically against this catalog, so the trainee can also run `/validate-data` on a draft.